Moving a streaming Claude app to a partner cloud doesn't remove the need to handle a response that a safety classifier cuts off. With the Messages API, that behavior is available for all models on both Google Cloud offerings (Claude Models on Google Cloud, Anthropic managed and Google managed), on Microsoft Foundry, on Amazon Bedrock and on Amazon Bedrock (bedrock-runtime). Managed Agents isn't listed on those platforms; its beta appears only for the Claude API and Claude Platform on AWS. Claude Platform calls the feature streaming refusals.